**A risk to the Claude Desktop sandbox when adding a managed key**

Claude Desktop's policy, the sandbox included, can be replaced as a side effect of a change that looks small. The situation arises when an administrator wants to add a single key, such as `disableDesktopLocalSessions` for turning off local Code sessions on devices where users applied the configuration locally. What can override the policy in that case is the introduction of new Claude Code managed settings.